**Q: I came across a Zoom plugin in anthropics/knowledge-work-plugins. What is it for, and does it list the Team Chat endpoints anywhere?**

The partner-built Zoom plugin in the GitHub repository anthropics/knowledge-work-plugins is a Claude plugin for planning, building and debugging Zoom integrations. Its Team Chat endpoints are listed inside the rest-api skill, in the file `references/team-chat.md`. The full path in the repository is `partner-built/zoom-plugin/skills/rest-api/references/team-chat.md`.

That file describes itself as the authoritative endpoint inventory for the Zoom Team Chat API. It mirrors the official Zoom API Hub OpenAPI document for the Team Chat product area, and its tables give each endpoint's method, path, summary and operation ID.